**Annotated walkthrough: reading and returning Claude's thinking blocks (Python SDK)**

This script asks Claude Opus 5.6 a question through the Messages API, prints a summary of its reasoning, and stores the turn.

```python
import anthropic

client = anthropic.Anthropic()
messages = [{"role": "user", "content": "Why might a nightly backup job run twice?"}]

response = client.messages.create(
    model="claude-opus-5-6",
    max_tokens=16000,
    thinking={"type": "adaptive", "display": "summarized"},
    messages=messages,
)

for block in response.content:
    match block.type:
        case "thinking":
            print(f"Thinking: {block.thinking}\n")
        case "text":
            print(f"Answer: {block.text}")

messages.append({"role": "assistant", "content": response.content})
```

**The `thinking` argument.** Thinking is the reasoning that Claude does before it answers. Setting this field turns thinking on where a model has it off by default. The same field can do the reverse with `{"type": "disabled"}`, which works only on models that accept that value. Here `"display": "summarized"` fills each thinking block with a readable summary, at no change in cost.

**The loop.** Reasoning comes back in blocks apart from the answer text. There are two kinds, thinking blocks and redacted thinking blocks, and summaries and signatures go with them. This loop prints only thinking and text blocks.

**The last line.** The script appends the entire `content` list, unchanged and including empty blocks, so that Claude keeps its earlier reasoning. A set of checks named preserved thinking determines whether Claude can use the blocks that you send back from earlier turns. Changing the system prompt, tools or earlier messages can make later thinking blocks invalid.

**A streaming variant.** An app can also stream the summary, showing it as it arrives and following it with the answer. With Claude Opus 5.6 and Claude Sonnet 5.6, the summary arrives after the reasoning ends.